**The end-to-end evaluation in the Claude Cookbook RAG guide**

The end-to-end evaluation in Anthropic's Claude Cookbook guide "Retrieval augmented generation" (published July 2, 2024) scores the final answers of a retrieval augmented generation (RAG) pipeline. A judge model reads the pipeline's Generated Answer next to a reference Correct Answer and replies in XML. In the recorded run, Claude 3 Haiku wrote the answers and Claude 3.5 Sonnet acted as judge. Each verdict is a `<content>` block with reasoning in `<explanation>` and true or false in `<is_correct>`:

```xml
<content>
<explanation>The Generated Answer is correct. ...</explanation>
<is_correct>true</is_correct>
</content>
```